**I only want one person's monthly limit. Do `user_ids` and `period` take plain strings in the Python SDK's effective limits call?**

Both filters are lists, even for a single member and a single period. This Spend Limits API read, in the SDK's beta namespace, fetches one Claude Enterprise member's effective cap, meaning the limit that applies to them:

```python
client = anthropic.Anthropic()

effective_limits = client.beta.organization.spend_limits.effective.list(
    user_ids=["user_01AbCdEfGh"], period=["monthly"]
)

for effective_limit in effective_limits:
    print(effective_limit.amount)
```

It needs an Enterprise Admin API key with `read:spend_limits`. If you are about to raise the cap temporarily for an incident, run this read first and store the value, because the rollback after the incident depends on it. The write method differs: `client.beta.organization.spend_limits.set` takes `period="monthly"` as a single string.